Severe performance degradation is the result of giving each participant a separate rendering control in a web app built on the Zoom Video SDK. A single rendering control should handle all of the videos instead. That advice is recorded in "Known Limitations & Quirks", the reference on common gotchas included with the partner-built Zoom plugin for Claude in Anthropic's knowledge-work-plugins GitHub repository.